**A link in a reply appears as plain text with its address**

When one of Claude's replies displays an address as text where a link that opens the browser was expected, the target may be a Claude sign-in, connector or API address. Links of those three kinds stopped opening in the browser on November 6, 2026. The change shipped in version 2.1.319 and applied to Claude Code in VS Code.